Much of a school department head's calendar repeats: a staff check-in every Monday, a planning session every other Thursday. Before relying on an AI assistant in her email and calendar app, she wants to know whether it supports meetings that come around on a schedule.

For Claude for Outlook, Anthropic's add-in for Microsoft Outlook, the answer is yes as of December 16, 2026. In the post "Advancing Claude for Microsoft 365," published that day, Anthropic listed what was new for email and meetings in Outlook and wrote: "We've added support for recurring meetings as well." The support arrived in the same update that let users save feedback on writing style for future email drafts, and in the same announcement that made Claude for Outlook generally available on all paid plans.